**I'm sketching an architecture that uses a cheap Claude model alongside an expensive one, and I'd rather not invent something from scratch. Which shapes should I look at first?**

Start with the two multimodel patterns that are common on Claude Platform. Both pair a lower-cost model with a frontier model so that the lower rate applies to most tokens.

1. **Executor and advisor.** The executor does the task and escalates hard decisions to the advisor.
2. **Orchestrator and workers.** The orchestrator delegates bulk work to lower-cost workers.

What moves between the models differs. In the first pattern, difficult decisions travel up from the model doing the job. In the second, high-volume work travels down from the model directing the job to cheaper models that carry it out.